The `User-Agent` header of webhook deliveries is left unspecified by the MCP Events extension (SEP-3415, Final, created 2026-10-05). When the proposal was written, a standard MCP user-agent format was under discussion in SEP-1336, and deliveries would follow that format if it were adopted. Either way, rules in a web application firewall (WAF) SHOULD NOT use user-agent matching as a security control.